`created_at`, `archived_at` and `updated_at` are read-only Strings on each item of the `anthropic_beta_bedrock_memory_stores` data source in the Anthropic Terraform provider (public beta). `created_at` records when the memory store was created. `archived_at` records when it was archived and is null if that hasn't happened. `updated_at` records the store's last change; archiving the store sets it too, though only the first time.

```hcl
data "anthropic_beta_bedrock_memory_stores" "example" {}

output "last_changed" {
  value = {
    for s in data.anthropic_beta_bedrock_memory_stores.example.items : s.id => s.updated_at
  }
}
```